Fatima, translating a spreadsheet exporter, discovers that the old program writes malformed output for one kind of input. Fixing it during the port would take five minutes, and she wants to know whether she may.

The BUG rule in the Claude Code Migration Kit's `templates/RULEBOOK.md` says no. When the original behavior is itself defective, such as malformed output or a crash, the port reproduces it bug-for-bug and marks the site `BUG(port):` with a repro, the steps or input that trigger it. The reason is Step 6, behavior matching, which asserts the defective output. Fixes ship only in a flagged post-parity change, made after the port matches the original. In the template's words, "The port's job is fidelity; improvement is a separate, reviewable commit." Fatima keeps the malformed output and adds the marker with her failing input.